**Q: Best way for my MCP tunnel stack to authenticate to the Tunnels API?**

Use programmatic access, the recommended option for MCP tunnels on Claude Platform (research preview). It is built on Workload Identity Federation, which you set up while creating the tunnel in the Claude Console. Your tunnel stack, the software running in your network, then does three things on its own: it mints short-lived API tokens from your identity provider, fetches the tunnel token, and generates and registers a CA certificate.

You need permission to manage federation rules, a registered OIDC issuer, and a federation rule with the `workspace:manage_tunnels` scope. If you can't meet those requirements, a manual flow exists in which you handle the tunnel token and certificates yourself.